**Confirming who issued a Claude Tag token and where it was addressed**

A service receiving a Claude Tag identity token through Federated agent access needs to know that Anthropic issued it and that it was meant for this destination. For the first, `iss` must equal `https://identity.anthropic.com/agents`, with the `/agents` path included. For the second, `aud` must hold the value registered for the gateway, cloud provider or authorization server, such as `https://gateway.example.com` for a gateway. Left unconfigured, most JWT libraries test neither claim. These comparisons are called the issuer check and the audience check.